With five minutes to present a research project, a speaker can use three slides with minimal text (bullets are acceptable) and strong visuals, telling a story instead of cataloging facts and letting passion come through. The Opportunity opens with setting, problem, a key figure and why it matters. Your Approach follows with the new angle, key experiments, what makes it feasible and decision tree highlights. Impact and Timeline closes with what will be learned or enabled, success metrics, milestones and the speaker's advantage. This layout is Format 1 in Skill 8, Integration and Synthesis, of the Bio-Research plugin's scientific-problem-selection skill.